About 20-40 ms of sound, or 640-1280 bytes, is what one raw audio callback typically holds when capturing from a Zoom Video SDK session on Windows. That range is typical and not fixed, since the size of the buffer changes between callbacks. The numbers are stated by the Zoom plugin's Raw Audio Capture example in Anthropic's knowledge-work-plugins repository.